A principal is reviewing a junior colleague's model for a $400 million acquisition. The plan has the company borrowing in year three to pay cash to its owners, yet the model shows no such payment, and it has no line for the costs of closing the deal.

The returns-analysis skill in Anthropic's anthropics/financial-services repository flags both items. According to the skill, dividend recaps (dividends funded by new borrowing) or interim distributions affect IRR, the internal rate of return, significantly, and should be included if they are planned. Here the year-three payout is planned, so it belongs in the model.

The skill also says not to forget transaction costs, which it puts at typically 2-4% of EV (enterprise value), because they reduce Day 1 equity value. On an enterprise value of $400 million, that typical range works out to $8 million to $16 million.